**Keeping the per-chat cost of Claude's context low**

Someone who wants standing information available to Claude without spending space on it in every conversation should know which forms are always present. Anthropic's system prompt, the instructions the user writes and Claude's memory notes all occupy the context window in each chat. Two forms stay small until they are put to use. One is a skill, loaded when triggered. The other is files in a folder, as long as that folder is not a Claude project.